The Code Modernization Playbook from Anthropic lists risk reduction as one return on modernizing code, and security is part of that case. It says modern systems incorporate current security practices and receive regular updates from active vendor and open source communities. According to the playbook, adopting the latest security practices and technologies better protects sensitive data and customer information from increasingly sophisticated cyber threats.